Console and Enterprise Admin API keys, the management credentials for Claude Console and Claude Enterprise organizations respectively, share a single replacement procedure:

1. Create a new key, following the steps for your kind of organization.
2. Switch your program to the new key, and check that its calls succeed.
3. Delete the old key.

The place where you create and delete the key depends on its kind, but the three steps stay the same.